**First step of tres-settings-management: identify the org**

The `tres-settings-management` skill, part of the TRES Finance plugin for Claude Code, tells Claude to confirm which TRES organization the user is connected to before doing anything else. It gives this GraphQL query for the check:

```graphql
query { admin { orgName } }
```

Claude is then told to report the result to the user as "You're connected to **{orgName}**.", with the returned name filled in.